**Access token and refresh token in Linked billing, side by side**

An app that links a customer through Linked billing (Claude Platform OAuth, in beta) can hold two OAuth tokens for that customer. They do different jobs and fail in different ways.

| | Access token | Refresh token |
|---|---|---|
| Purpose | Calls Claude and bills the customer | Obtains a new pair of tokens |
| Longest life | 1 hour | 1 year from the code exchange |
| Lifetime field in a refresh response, in seconds | `expires_in` | `refresh_token_expires_in` |
| After a refresh | The earlier one stops working within a few minutes | The new one replaces the one sent |

**The access token** is scoped to a single customer. If the code holding it has a bug or leaks it, only that customer can be billed. The scope doesn't make it harmless: anyone holding it can charge that customer until expiry, so it must stay secret.

**The refresh token** is single-use. Send it before the access token runs out, and save the new refresh token from the response before putting the new access token to work. Rotation gives you a new value but no additional time, because the 1-year limit still counts from the code exchange.

Single use has one exception. If the answer to a refresh is lost, the same token may be repeated once within 30 seconds to recover it. Sending it again more than 30 seconds after the first use ends the customer's connection, the record that ties their Claude organization to your user profile, and you have to link them again. For that reason, automatic retries on the refresh request should be disabled both in the HTTP client and in any proxy.